**Q: I've shipped a Zoom Video SDK app on Linux and I'm porting it to the browser. I assume I still grab the command channel with `getCmdChannel()`?**

No, the method has a different name on Web. `getCmdChannel()` belongs to the Linux and Windows native SDKs. The Zoom Video SDK for Web provides the command channel, which carries custom messages between participants in a session, through `client.getCommandClient()`. The Zoom plugin's Web example in Anthropic's knowledge-work-plugins repository calls this the key difference from the native SDKs. Make the call after joining the session:

```javascript
await client.join(topic, jwt, userName);
const cmdClient = client.getCommandClient();
```

The returned `cmdClient` object is what you use to send commands.